The university lab where Priya works as IT coordinator has sent out more than a hundred invitations to its Anthropic organization this term. Her script for checking them prints exactly twenty and stops, and she suspects the rest were lost.

The cause is the page size. On the Claude API's List Invites endpoint, `GET /v1/organizations/invites`, the `limit` query parameter sets how many items come back per page, and its default is `20`. It accepts any number from `1` to `1000`. Priya raises it:

```bash
curl "https://api.anthropic.com/v1/organizations/invites?limit=500" \
    -H 'anthropic-version: 2026-10-21' \
    -H "Authorization: Bearer $ANTHROPIC_API_KEY"
```

Since `1000` is the ceiling, an organization with more invites than that needs several requests. The `has_more` field in the response tells her whether further results remain.